The web fetch tool on Claude Platform retrieves the full content of specified webpages and PDF documents and adds that live web content to Claude's context. Once the tool is included in an API request, Claude determines when a fetch is needed, judging from the prompt and from the URLs available to it. After the content arrives, Claude analyzes it and writes a response, which can optionally include citations.